Limits of 10 MB per file and 23 MB per email apply when Claude attaches files to Gmail emails and drafts in Claude Desktop on 3P, and roughly 7 MB per file is the limit for uploads to Google Drive. Both actions need Claude Desktop 20.10192.0 or later and Google's Gmail or Drive server listed in `managedMcpServers`. The setting behind them is `mcpFileUploadsEnabled`, and an organization that set it to `true` earlier gets both actions the moment a device updates. HIPAA-ready organizations on the Enterprise Admin Console and Code sessions on SSH hosts are excluded.